**Q: I listed my org's limits with `/v1/organizations/rate_limits` and there's nothing for Claude Managed Agents. Bug?**

That's expected. The `/v1/organizations/rate_limits` endpoint of the Rate Limits API, part of the Claude Admin API, returns the limits applied at the organization level for the Messages API and its supporting resources. Limits for other products, such as Claude Managed Agents, are not included.

What you do get is a list of rate limit groups: groups of models that share limits, plus groups for the Message Batches API and the web search tool. Don't read a product's absence from this response as a statement about its limits, because the endpoint simply leaves other products out.